A Claude turn that ends in a refusal may leave behind a tool call whose input is incomplete. Executing that call would hand the tool cut-off arguments. Code that streams through `client.beta.messages.toolRunner` (beta) in the TypeScript SDK avoids this by getting the completed message for the turn and breaking when its `stop_reason` is `refusal`, before the runner gets to the tools.

```typescript
const message = await messageStream.finalMessage();
if (message.stop_reason === "refusal") break; // skip this turn's tools
```